A yoga studio's booking app has a coding agent that was warned by a stronger model about daylight-saving bugs. The agent ran its own test, saw it pass and ignored the warning.

For the advisor tool (a Claude API beta, header `advisor-tool-2026-03-01`, in which an executor model consults a higher-intelligence advisor model), Anthropic suggests an advice-handling block placed directly after the timing block in the executor's system prompt:

```text
Give the advice serious weight. If you follow a step and it fails empirically, or you have primary-source evidence that contradicts a specific claim (the file says X, the paper states Y), adapt. A passing self-test is not evidence the advice is wrong — it's evidence your test doesn't check what the advice is checking.
```

Two grounds justify adapting: a followed step failed in practice, or a file or paper contradicts a particular claim. The booking agent had neither. Under this block, its green test indicates that the test doesn't check the daylight-saving case the advisor raised.